Three cards sit on a recruitment agency's automation canvas for a consultant who has left for a rival: deactivate the company login, end the Claude sessions, end the company login's sessions. The developer needs to know how to chain them.

Order matters for a Claude Enterprise organization, because disabling an account in the identity provider might not end sessions that are already open. The safe sequence is:

1. Sign the person out of the identity provider.
2. Sign them out of Claude with the Admin API's sign-out endpoint (in beta), `POST /v1/organizations/users/{user_id}/sign_out`.
3. Remove them with `DELETE /v1/organizations/users/{user_id}`, or disable their identity provider account if the organization requires single sign-on.

Step 3 is required, since a member who is only signed out can sign in again immediately. Both API calls need the `write:members` scope, and removal returns 400 where SCIM provisioning manages membership.